A junior analyst using a packet-capture explainer app follows the vendor's link to Anthropic's Verification Portal, logs in, and finds no way to finish. The page reads **Admin access needed**.

The vendor's enrollment link is meant to connect the customer's Claude Platform user profile, the record that identifies their traffic, to their Anthropic organization. Only an admin or owner of the organization can link a user profile, and anyone else sees that message and can't link it. Two routes lead forward. The analyst can switch to an organization where they are an admin or owner. Otherwise the vendor tells the customer that an admin or owner of their Anthropic organization has to open the link. Since a link lasts about an hour, the vendor creates a new one if it has expired by then.